**Where the invalidated part of the cache begins**

The starting point of a prompt cache loss can identify its cause in a Claude Messages API conversation with async tools. If the loss begins at the previous result, check whether Claude's last response was empty or was omitted from the history. If it begins at a call's most recent result ahead of a `compaction` block, check whether the last response stopped at that block. In both situations, the trigger can be a late result sent next for an async call.